**Q: We're a fraud team and someone mentioned a Trustfull connector on the Claude marketplace. If I've got a phone number, an email and an IP from the same case, can I look at them together in Claude and get an explanation?**

Yes. The Trustfull connector brings the fraud intelligence and risk assessments of Trustfull, a platform that works from phone, email and IP address signals, into Claude. According to its marketplace listing, users can investigate multiple identifiers together, which fits the case you describe. You can retrieve risk signals and reason codes for those identifiers, and you can then ask Claude to analyze the findings and explain them.